**"Latest file" picks the wrong file**

A translation bureau's portal shows the most recent attachment in each claude.ai project by taking the final entry in the list. For most projects it is correct. For a few, it shows an old glossary whose name starts with "z."

Ordering in the Compliance API for Claude Enterprise depends on what is listed. List projects sorts by creation date ascending, so the oldest project comes first. List project attachments sorts by `created_at` ascending and breaks ties by `id`. A project in the new projects experience, where Claude runs the work in remote sessions, has its attachments sorted by file path instead.

The final entry is therefore the newest only for projects outside the new experience, and only once every page is fetched. For projects in the new experience, position in the list reflects the file path and says nothing about upload time.